**Q: I'm new to this. When Claude sets up the simple CRM through the Small Business plugin, what does it actually record about each customer or lead?**

People go on the Contacts tab of the lightweight CRM, the spreadsheet-style tracker defined by the crm-autopilot skill in Anthropic's Small Business plugin. That tab has eight columns: Name, Company, Email, Phone, Role, First seen, Last contact and Notes. First seen is a date. Last contact is auto-updated on every logged activity, so when a call or email with that person is logged, the column changes without the owner typing anything. Details about opportunities, such as value and stage, sit on the separate Deals tab.